# Test plan for a hand-written thinking stream parser

A parser that assembles content blocks from Claude API stream events, without the SDK's helper, needs fixtures for the cases in which text is absent. This plan assumes that the app calls Claude Opus 5.6 with `display: "summarized"` and sends the `thinking-token-count-2026-05-13` header, a beta that adds estimated token counts to `thinking_delta` events.

**Fixture 1: an estimate with no text.** Feed the parser this event data:

```json
{"type":"content_block_delta","index":0,"delta":{"type":"thinking_delta","thinking":"","estimated_tokens":150}}
```

Pass condition: the progress count grows by 150 and the block's text is unchanged.

**Fixture 2: an estimate in a redacted block.** A `redacted_thinking` block holds encrypted data for reasoning redacted for safety, and it arrives whole in `content_block_start`. Open one, then send the event from fixture 1 at that block's index. With the beta header such events can occur there, and the block has no text field to append to. Pass condition: no exception, and the block is preserved as received.

**Fixture 3: interrupted reasoning.** Claude Opus 5.6 and Claude Sonnet 5.6 deliver a summary only when the reasoning is over, so a refusal, an error or a limit such as `max_tokens` that interrupts the reasoning leaves no summary. Write one case for each cause. Repeat them for any non-streaming code path, because the outcome there is the same.

**Fixture 4: a normal ending with an empty `thinking` field.** Summaries can be absent even when nothing went wrong. Pass condition: the interface renders the answer without reporting a failure.

**Fixture 5: the follow-up request.** Give the empty block from fixture 4 a `signature`, the encrypted form of the full thinking. Pass condition: the block goes back in the assistant message like any other thinking block.